`response.model` deserves a look whenever client-side fallback (beta), the Claude SDK middleware that retries refusals on listed models, is installed. The field reports the model that served the response, which may be a fallback rather than the one requested. In Python:

```python
print("Served by", response.model)
```

For a stream, `response` comes from the final message:

```python
response = stream.get_final_message()
```

Handovers between models are marked by `fallback` blocks, just as they are with server-side fallback.